**Limiting a bookshop scout to British and German sellers**

To find rare editions, a book-scouting agent should visit British shops and one German seller. The developer's draft list reads `co.uk`, `catalogue` and `bücher.example.com`, and none of the three is valid.

Domain lists on the Claude Managed Agents `web_search` and `web_fetch` tools need a full domain in ASCII:

| Draft | Problem | Fix |
| --- | --- | --- |
| `co.uk` | Bare registry suffix, refused like `com` and `gov.uk` | Each shop's domain, such as `example.co.uk` |
| `catalogue` | Single-label name, refused like `intranet` | The site's full domain |
| `bücher.example.com` | Non-ASCII character | The Punycode form, `xn--bcher-kva.example.com` |

Punycode is the `xn--` spelling of an internationalized domain name. A whole suffix cannot be listed in `allowed_domains` or `blocked_domains`, so the British shops are named one by one, up to 64 domains per list.